A freelance web developer named Hana is configuring Claude Code for a new client project. She has three jobs on her list, which are writing a `CLAUDE.md` file, filling in a `settings.json` file and adding a hook, and she would like to see someone's real version of each first.

The GitHub repository anthropics/claude-code-playground, from Anthropic's DevRel team, keeps each kind in its own folder. For hooks she opens `claude-code/hooks/`, which holds hook examples. For the project file she opens `claude-code/claude-md/`, which contains real `CLAUDE.md` files with commentary. For configuration she opens `claude-code/settings/`, where the `settings.json` examples live.

These are personal setups that team members share as-is. The repository offers no support and no guarantee that they still work, so Hana tests whatever she borrows.